A code reviewer on a dog-training app leaves a comment: "Which setting tells the API to spare the newest exchanges when it summarizes?" The pull request sets nothing of the kind, and the reviewer suspects an omission.

Nothing is missing. In keep-tail compaction, a beta Claude Platform technique (header `compact-2026-09-04`) that summarizes older turns and resends recent ones verbatim, no parameter selects the surviving turns. The Claude API does not make that choice; the application does, by picking a cut point in its own message history. Messages before the cut go into the compaction request. Messages from the cut onward are kept and sent after the summary.

In Python the cut is an ordinary slice index:

```python
older, recent = history[:split], history[split:]
```

The reviewer should therefore check how `split` is computed, since that value alone determines what stays.